Mei has three major releases of Node installed on her laptop and wants to confirm that a change to the Anthropic SDK for TypeScript behaves on each of them, without switching versions by hand.

The repository's ecosystem tests, which run the packed SDK inside small projects, accept a `--node-versions` flag for this:

```sh
pnpm test:ecosystem --node-versions 20,22,24
```

Projects whose `project.json` sets the optional `perNodeVersion` field then run once per listed, installed Node major instead of once under the current `node`. The runner finds each major where actions/setup-node, nvm, fnm or volta install it. If Mei keeps a version somewhere else, she can use the environment variable `$ECOSYSTEM_NODE_<major>`, which points to a bin directory.